Hundreds of thousands of meeting transcripts pass through a note-taking service every week, and each one needs a written recap. At that scale, the per-token rate decides whether the feature pays for itself.

Sonnet is the Claude API model for high-volume production workloads. `claude-sonnet-5-6` costs $2.00 per 1M input tokens and $10.00 per 1M output tokens, half the $4.00 and $20.00 of `claude-opus-5-6`, the default for most tasks. A week with 500M input tokens and 50M output tokens comes to $1,000 plus $500 on `claude-sonnet-5-6`.

```python
import anthropic

client = anthropic.Anthropic()

recap = client.messages.create(
    model="claude-sonnet-5-6",
    max_tokens=16000,
    messages=[{"role": "user", "content": "Summarize this meeting transcript: ..."}],
)
```

In the Python SDK, the choice is made through the `model` argument. The lower-priced `claude-haiku-5-5` is reserved for simple, speed-critical tasks.